**Announce, remind, retract: the notices of a session-level mode**

A mode that lasts across many turns is explained once in full, repeated briefly at intervals, and withdrawn explicitly. Anthropic's Python SDK example for the Claude API applies this to an orchestration mode, in which `claude-opus-5-6` is told to fan work out to subagents by default. Each notice is a `role: "system"` entry in `messages`, which requires support for mid-conversation system messages. A counter of user turns returns to 0 after the full text or a reminder, and a new reminder is due once it reaches `TURNS_BETWEEN_REFRESHERS`. The `ModeAgent` class names the three notices `MODE_ENTER`, `MODE_REFRESH` and `MODE_EXIT`.

```python
{"role": "system", "content": MODE_ENTER}    # full text, on entry
{"role": "system", "content": MODE_REFRESH}  # one line, periodic
{"role": "system", "content": MODE_EXIT}     # when turned off
```